A translation agency runs an agent through a very long equipment manual. The developer has hand-written code that trims old messages, and it keeps breaking. Worse, the exact terms agreed with the client in chapter one have to be applied word for word in chapter forty.

Two Claude Platform features are worth using together for long-running agents like this. Compaction summarizes older conversation context on the server, automatically, as the conversation approaches the context window limit. It keeps the active context small without client-side bookkeeping, which replaces the trimming code.

The memory tool covers the other need: it preserves information that must survive summarization. Claude writes the agreed terms to a file, and the agency's application stores it:

```json
{
  "command": "create",
  "path": "/memories/glossary.txt",
  "file_text": "valve seat = Ventilsitz\n"
}
```

Claude can read that file back on demand with the `view` command.